Threads in a Claude Managed Agents (beta) dynamic workflow run are context-isolated event streams, each with its own conversation history, and the API reveals what the workflow gave every one of them. Two items are readable. When the workflow defined the agent that a thread runs, that agent's system prompt is the `system` value on the thread's `agent`. The thread's first input shows up as an `agent.thread_message_received` event, found on that thread's own stream. The `system` route applies to workflow-defined agents; the first input is available for each thread.